**Claude Code and Claude Agent SDK: conversations from another organization**

Claude Code and the Claude Agent SDK can return a 403 error when you continue a conversation that came from another organization. The error can happen on any model. To carry on with that conversation, authenticate with a credential belonging to the organization where it originated. If you have no access to that organization, start a new conversation.